In the Models API on Claude Platform, the path `capabilities.server_tools.web_search.supported` holds a model's web search support. Reading the value for a model, for example `claude-haiku-5-5`, shows whether it accepts the web search tool, which gives Claude real-time web content. An application can make this check before it sends a request that includes the tool.